"What the user sees while waiting" is the group of Claude API latency levers for silence before the first visible output. It contains streaming, the thinking display, a status line and a spoken holding phrase. Their effect is mostly on how long the wait feels and much less on how long it actually lasts. One caution applies to the display: a display setting can delay the first text.